**Quicker replies for an agent hosted on Google Cloud**

Priya's support tool drafts answers while a customer waits on the line, and she is willing to pay more for speed. Her company reaches Claude through Claude Models on Google Cloud (Anthropic managed).

Fast mode fits this need. Version 0.3.352 of the Claude Agent SDK for TypeScript added fast mode on Claude Models on Google Cloud (Anthropic managed). A session that passes `fastMode` in its `settings` runs fast and is charged the fast mode price.

One condition applies to the Fable model: a session runs fast on Fable only if it starts or resumes on Fable. If Priya wants the combination, she has to begin or resume the session on that model. She should also check which of her existing sessions already pass `fastMode`, because since 0.3.352 those sessions run fast at the fast mode price.